Priya has spent an hour with Claude Code tracing a flaky payment test. She wants a helper agent to try a second theory, and her habit is to write out a long recap so the helper knows what has been ruled out.

A forked subagent removes the need for the recap. Claude Code 2.1.232 (August 13, 2026) turned subagent forking on by default. A subagent spawned with this type inherits the full conversation and the prompt cache:

```
subagent_type: "fork"
```

The same release changed where spawned agents run: in interactive sessions, agent spawns that are not teammates began running in the background by default. Priya can check that her installation includes both changes by running `claude --version` and looking for 2.1.232 or later.